A repository admin who uses the Anthropic API directly can get the GitHub app and its required secrets set up through a guided command. Admin rights are needed both to install the app and to add secrets, and only direct Anthropic API users have this route. After starting Claude Code in the terminal with `claude`, the admin enters:

```
/install-github-app
```

This is the quickstart for Claude Code Action (anthropics/claude-code-action), and its README calls it the easiest setup method.